Prompt engineering for Claude comes second in the order of work. Three things come first: clearly defined success criteria for the use case, some ways to test empirically against those criteria, and a first draft prompt to improve. When any of them is absent, Anthropic advises spending time to establish it before moving on. Help is available for each gap, with "Define success criteria and build evaluations" giving tips and guidance and the Claude Cookbook's metaprompt recipe generating a draft.